**We're winding down Claude Tag. Can I just switch it off, let the plan lapse, and assume our data disappears?**

That assumption is wrong. Letting a plan lapse, turning Claude Tag off, or simply not using it anymore deletes nothing on its own. The one exception is a retention period for sessions, if your organization has one, which can delete sessions.

To delete a Slack workspace's Claude Tag data from Anthropic's side, disconnect the workspace or uninstall the Claude app. Take extra care on Slack Enterprise Grid, where an uninstall doesn't always delete that data. Messages and files in Slack itself stay under your workspace's retention settings and have to be deleted in Slack.